**"Few common genes" in spatial deconvolution**

"Few common genes" is an issue listed in the spatial deconvolution reference of the scvi-tools skill in Anthropic's bio-research plugin. DestVI, the method that estimates cell type proportions per spot, requires gene overlap between the single-cell reference (`adata_sc`) and the spatial data (`adata_spatial`). The overlap is computed this way:

```python
common_genes = adata_sc.var_names.intersection(adata_spatial.var_names)
print(f"Common genes: {len(common_genes)}")
```

When the printed count is small, the skill's document attributes it to different gene naming in the two datasets. Its solution is to convert gene names between Ensembl IDs and gene symbols.